**The `computer-use` MCP server in the Claude Code CLI**

`computer-use` is a built-in MCP server that lets Claude open apps, click, type, and see the screen on macOS 14 or later. It is off by default. To enable it in a project where it shows as disabled, open the MCP menu in an interactive session:

```text
/mcp
```

Select `computer-use` in the server list and choose **Enable**. If Claude Code asks **Turn on computer use?**, choose **Turn on**. The feature is available on Pro, Max, and Ultra plans and is in public beta on Team and Enterprise.